**Q: My understanding is that Anthropic's enterprise-search plugin favors newer results when timing matters to the question. Do I have that right?**

A: You do. For time-sensitive queries, the plugin's search skill tells Claude to prioritize recency when ranking results. The rule carries that condition: it applies to queries that are time-sensitive. Elsewhere in its instructions, the skill has Claude look for recency signals in the query, such as "this week", "last month" or specific dates. It also lists freshness as one of four ranking factors, alongside relevance, authority and completeness, with more recent results ranking higher for status and decision queries.